Suppose a team already operates SPIRE with its OIDC Discovery Provider and wants one workload to call the Claude API through Workload Identity Federation. The team creates a registration entry for the workload and gives it a means of fetching a JWT-SVID (a signed JSON Web Token holding its SPIFFE identity) for the audience `https://api.anthropic.com`. The remaining SPIRE-side task is making the tokens name the discovery URL as their issuer, which is done by setting SPIRE Server's `jwt_issuer` to that URL.